**Refused save: effect on the attestation and the Activity Feed**

A comment-related refused save happens when claude.ai's Security posture page blocks a save because an attestation's comment is hidden from the organization or could not be loaded. It has two consequences that hold for both messages. The attestation remains exactly as it was before the attempt, and the Activity Feed gets no activity for the attempt.